A hobbyist programmer reading through Anthropic's claude-code-playground repository on GitHub wonders what would happen if something she wrote ended up there. Would strangers' bug reports become her responsibility for years afterward?

The repository's Individual Contributor License Agreement v2.2, an agreement between each contributor and Anthropic, PBC, answers this in section 6, Support and Warranties. It states: "You are not expected to provide support for Your Contributions, except to the extent You desire to provide support." A Contribution is original work intentionally submitted to Anthropic for inclusion in, or documentation of, its products. The contributor picks among three options: support for free, support for a fee, or no support at all.

Her question is hypothetical at present, because the repository's README says it is maintained by the Anthropic DevRel team and is not accepting outside contributions yet.